# What the environment decides: implicit settings in Claude clients for Amazon Bedrock

Clients that call Claude on Amazon Bedrock read much of their configuration from the machine they run on, so moving a service to a new host can change its behavior.

An absent region produces opposite outcomes in two SDKs. Python's `AnthropicBedrock` looks at `AWS_REGION` / `AWS_DEFAULT_REGION`, then at the boto3 session or AWS profile, including `~/.aws/config`, and stops with `ValueError` when nothing turns up. TypeScript's `AnthropicBedrock` reads `AWS_REGION` and otherwise uses `us-east-1`; it doesn't take a region from `~/.aws/config`.

Absent credentials get an explicit guard in C#, where `AnthropicBedrockClient` lives in the `Anthropic.Bedrock` namespace:

```csharp
AnthropicBedrockClient client = new(
    await AnthropicBedrockCredentialsHelper.FromEnv()
    ?? throw new InvalidOperationException("AWS credentials not configured.")
);
```

After `client.Messages.Create` succeeds, `response.Content.Select(block => block.Value).OfType<TextBlock>().Select(textBlock => textBlock.Text)` yields the text.

Go and Java defer to the default AWS credential provider chain. Go hands `bedrock.WithLoadDefaultConfig(context.Background())`, from `github.com/anthropics/anthropic-sdk-go/bedrock`, to `anthropic.NewClient`. Java adds `.backend(BedrockBackend.fromEnv())` to `AnthropicOkHttpClient.builder()`, importing `com.anthropic.bedrock.backends.BedrockBackend`.

For the `ant` CLI, the risk is a setting that is present. In its latest version, `--bedrock-region` or `ANTHROPIC_BEDROCK_REGION` selects `bedrock-runtime`, and the default AWS credential chain signs the request unless `AWS_BEARER_TOKEN_BEDROCK` is set. These outrank the region and can divert the call, so leave them unset:

- `ANTHROPIC_API_KEY` and `ANTHROPIC_AUTH_TOKEN`
- a profile from `--profile` or `ANTHROPIC_PROFILE`
- Workload Identity Federation variables
- another cloud platform's settings

On the new host, run `ant auth status` with the same region setting and check that `(active)` appears on the `Bedrock` row.